To get Slack notifications from the Legal Builder Hub, a user first connects Slack, and the route differs between Claude Cowork and Claude Code. In Cowork, the user opens Settings, then Connectors, chooses Add, picks Slack and signs in. A Claude Code user instead adds the Slack MCP to their config or uses the `/mcp` command. These two paths are the example instructions given in the `legal-builder-hub` plugin's `cold-start-interview` skill, for Claude to offer when its check finds that Slack isn't connected.